**My fullscreen-only MCP App sometimes comes back as if freshly loaded. Doesn't it keep running while Claude shows its card?**

Not always. When a view (one rendered instance of your MCP App's UI in Claude) lists `fullscreen` without `inline` in the `availableDisplayModes` that it passes to the MCP Apps SDK `App` constructor, Claude shows a card in the conversation in place of the view. Behind that card, the view can stop running. Two examples are when the user hasn't seen the view yet and after the view requests the `inline` mode.

When the view loads again, it starts from your HTML. That is the fresh load you're seeing, so write the view on the assumption that it may restart instead of running continuously behind the card.